**Q: My PM always wants upside and downside cases on margins. Can Claude add those to the workbook itself?**

Yes. Claude for Excel can build best/base/worst scenarios around an assumption range, such as gross margin, and put them in a new Scenarios tab of your workbook. Ask for this once you have signed off on the assumptions.

Suppose Claude flagged your FY28E gross margin of 43.0% after an earnings call and you decided to keep it. With the workbook open, you could type this in the Claude for Excel sidebar:

```
ok keep the 43% — build me best/base/worst around the margin range in a new Scenarios tab
```

That one request states your decision on the assumption and says where the scenarios go.